A contract-drafting tool starts on Claude Sonnet 5.5 and escalates hard clauses to Claude Opus 5.5. Its developer treats the handoff as a fresh start and gives each model its own prompt.

Under preserved thinking on the Claude API, a switch by itself never fails the prefix check (unchanged conversation before a replayed `thinking` block), but it does not permit re-rendering `system` or `tools`. A re-render that persists into later requests on the model that minted the blocks is a break. A fixed prompt per model can be one too: observed on 2026-12-16 on the Claude API in `"error"` mode, Claude Sonnet 5.5 to Claude Opus 5.5 with separate prompts returned a 400 on the switch.

The tool should replay the stored prompt and tool text to both models. Only three boundaries are declared: a new conversation, a user-invoked reset, and a request after compaction that sends no thinking blocks.